A retrieval augmented generation (RAG) prompt carries both a question and the passages retrieved for it, and the July 2024 Claude Cookbook RAG guide marks each one off with its own XML tag. Inside the Python function `answer_query_advanced`, the retrieved passages are introduced as documents "meant to provide context as you answer the query". The question goes between `<query>` tags and the retrieved context goes between `<documents>` tags.

```text
<query>
{query}
</query>
...
<documents>
{context}
</documents>
```